**I'm writing one internal service that talks to both the Admin API and the Compliance API for our Claude Enterprise organization. How does it authenticate?**

With an Enterprise Admin API key. For a Claude Enterprise organization (the kind managed on claude.ai), that key type is what the Admin API accepts and what the Compliance API accepts, and the same goes for every other API listed on the Enterprise Admin API key scopes page. What the key can reach is decided by its scopes, so select the ones that your service's endpoints need. Keep in mind that an Admin API key can't call Claude itself. If the service also sends messages, that part needs a Developer API key.